**Quieting pop-ups on training-room computers**

An IT trainer runs workshops on machines with a third-party (3P) deployment of Claude Desktop. After updates, attendees see announcements about new features and start exploring them instead of following the lesson. He asks the administrator whether those can be hidden.

The key for this is `disableFeatureDiscovery`, which Claude Desktop v1.21459.0 (2026-07-14) added for 3P deployments. It hides unprompted feature announcements, such as the "What's new" nudge that follows an update and the tips about new features. It does not remove the release notes, which remain available from the menu. The administrator sets `disableFeatureDiscovery` in the deployment's configuration, the announcements stop interrupting the workshop, and an attendee who wants to know what changed can still open the release notes from the menu.